**Q: I'm blocked on a teammate's pull request and keep refreshing the page. Can Claude Tag watch it, or does it only follow PRs it opened itself?**

Claude Tag can subscribe to a GitHub pull request regardless of whether Claude or a person opened it. Name the pull request and its repository in a Slack message, and Claude posts in that thread when the pull request updates. Because Claude reads the pull request's workflow runs and logs, the post tells you whether the checks passed or failed. The repository must be one an admin granted for the channel. A subscription counts as standing work, which you can list or cancel later when you no longer need the updates.